**Q: First time setting up a GitHub Action here. Do I need to install Python packages or anything else before using the Claude Code Security Reviewer?**

No. The action in anthropics/claude-code-security-review handles all dependencies automatically. You install it by following the README's Quick Start, which means adding this to `.github/workflows/security.yml`:

```yaml
name: Security Review

permissions:
  pull-requests: write  # Needed for leaving PR comments
  contents: read

on:
  pull_request:

jobs:
  security:
    runs-on: ubuntu-latest
    steps:
      - uses: actions/checkout@v4
        with:
          ref: ${{ github.event.pull_request.head.sha || github.sha }}
          fetch-depth: 2
      
      - uses: anthropics/claude-code-security-review@main
        with:
          comment-pr: true
          claude-api-key: ${{ secrets.CLAUDE_API_KEY }}
```

The API key must be enabled for both the Claude API and Claude Code usage. The action is not hardened against prompt injection and should only review trusted PRs. The README also recommends using the Claude Security plugin's GitHub Action instead of this one.